In a robotics lab, an agent writes test procedures for robot arms, and the guidance that it gets from a stronger model runs longer than the team wants to pay for. A researcher proposes limiting each consultation to 500 tokens.

The advisor tool, a Messages API beta enabled with `advisor-tool-2026-03-01`, lets an executor model consult an advisor model, and its definition has a `max_tokens` integer for this purpose. The lowest permitted value is 1024, so 500 is too small.

```json
{"type": "advisor_20260301", "name": "advisor", "model": "claude-opus-5-6", "max_tokens": 2048}
```

The limit applies to each advisor call and covers the advisor's whole output, meaning its thinking as well as the advice text. A value of 2048 is therefore shared between the two. When the parameter is omitted, the advisor model's own output cap is the limit. Managed Agents offers no `max_tokens` option for its advisor.